A pull request for a farmers' market vendor portal adds `Anthropic.Bedrock` with the comment "for AWS". The reviewer recalls that the company actually chose Claude Platform on AWS, and wonders whether the two names mean the same thing in code.

They don't. The Anthropic C# SDK supports them through different NuGet packages. `Anthropic.Bedrock` is for Amazon Bedrock. Claude Platform on AWS uses `Anthropic.Aws`, and its client class is `AnthropicAwsClient`, which is available in beta.

The corrected pull request references `Anthropic.Aws` and tells the client which workspace to use. There are two ways to do that: set `WorkspaceId` on the `AnthropicAwsClient`, or set the `ANTHROPIC_AWS_WORKSPACE_ID` environment variable. The portal's deployment scripts already define environment variables, so the team picks the second way and notes the beta status in its dependency list.